The `REVIEW.md` file of anthropics/anthropic-sdk-go, the GitHub repository for the Anthropic SDK for Go, lists issues that a reviewer reports as Important in addition to functional bugs. One is a violation of the repository's `CLAUDE.md` file, and the reviewer must quote the rule that was broken. Another is a new public name, parameter or option that the pull request (PR) description does not list. A third is a behavior change that still applies when the PR's feature is switched off.